**Worked example: a technically strong invention meets the practice profile**

Suppose a hypothetical disclosure for a mechanical invention goes to `/ip-legal:invention-intake`, the first-pass screening skill in the ip-legal plugin of Anthropic's claude-for-legal repository. It describes a new way of doing a task and explains why earlier approaches failed.

*Novelty.* The skill lists three green flags: a new mechanism rather than a new application, a new combination whose result is unexpected rather than merely additive, and a solution to a problem the field had not solved, with an account of why prior approaches failed. This disclosure matches the first and third. Had it claimed only to be "faster," "smaller" or "cheaper," the match would be less certain, because the skill notes that such results are sometimes unexpected and sometimes obvious.

*Obviousness.* The green flags here are teaching away (prior art expected the opposite result or said the approach wouldn't work), an unexpected result that a person of ordinary skill in the art would not have predicted, and long-felt need (the problem was known and attempts to solve it had failed). The record of failed attempts points toward long-felt need.

*Company fit.* Now suppose the company's practice profile lists only software among its technology areas of interest. The skill says that an invention outside those areas is often a decline even when the technical screen is clean.

*Budget.* If the invention were inside those areas, filing budget posture would still shape the recommendation. An aggressive posture files everything that passes the screen, a selective one files the best few, and a minimal one files only what the business needs to protect.